A mentor at a community learning center has a student who owns a phone but no computer and who asks whether building apps is possible at all. The mentor can point to a story in Anthropic's Replit case study. One developer in India built their first applications entirely from a phone using Agent 4, Replit's Claude-powered AI agent that builds software from natural-language descriptions. That developer earned enough to buy a laptop and now builds enterprise systems on the Replit platform. The case study offers this as an illustration of Replit's global reach. It is one person's experience, and it shows that first applications have been built on Replit with a phone alone.